Oleksandr's tunnel lookup job fails now and then, and its log records only the HTTP status, such as 403. He wants the log to say something more specific so that the support team can tell one failure from another.

His job calls Get Tunnel, the deprecated beta endpoint `GET /v1/organizations/tunnels/{tunnel_id}` of Anthropic's Admin API, which retrieves one MCP tunnel by ID. This endpoint lists one specific error code, `sandbox_egress_restricted`, which arrives with HTTP status 403. The code is in the response body, as the value of `error.details.error_code`, so Oleksandr should parse the body and log that field beside the status.

His handler also needs a fallback branch, because any method, including this one, can return the general HTTP errors of the Claude API. The endpoint itself will be removed after a migration window and is superseded by `/v1/tunnels` on the Claude API.